**Q: I like to see the tool surface before enabling any integration. Which tools does the ClickFunnels connector expose to Claude?**

The ClickFunnels connector's listing in the Claude marketplace shows eleven tools:

- `create`
- `current_workspace`
- `describe_category`
- `destroy`
- `fetch`
- `list`
- `list_workspaces`
- `read_action`
- `switch_workspace`
- `take_action`
- `update`

Three of the names refer to workspaces: `current_workspace`, `list_workspaces` and `switch_workspace`. None of the eleven is named for a specific ClickFunnels area such as funnels, contacts or courses. According to the listing, access is scoped on every request to the workspaces and per-category read/write permissions you granted when connecting, and every write action goes through the ClickFunnels V2 API with your permissions.